**Someone told me that Kindora's pitch-practice voice tool was built in a single night. True?**

True. Briana Baker, a founder in one of Kindora's accelerator cohorts, wanted to teach young people how to do fundraising pitches. That evening Kindora co-founder Justin Steele sat down with Claude Code at 9 PM, and by 1:30 AM he had a working interactive voice tool. The tool acts as a program officer and asks challenging questions, then uses Claude to analyze the transcript against a nonprofit sales training curriculum. Steele tested it himself by practicing a pitch to a real foundation. According to Anthropic's case study, it was ready to use when he showed it to the accelerator cohort the next morning.